**Questions and answers on Claude Code dialog shortcuts**

*Which keys work in the theme picker?*
The `ThemePicker` context, one of the interface areas that Claude Code's keybindings are grouped by, has two actions. To toggle syntax highlighting, press Ctrl+T (`theme:toggleSyntaxHighlighting`). To edit the highlighted custom theme, press Ctrl+E (`theme:editCustom`).

*How do I get from the tabs of a dialog to the list beneath them?*
`Up` and `Down` shift focus between the tab row and the content of the tab. A list in that content takes keys only while focus is on it.

*Can I page through a long diff?*
You can in the detail view of the earlier diff viewer, which `/diff` opens outside fullscreen rendering after you disable the `cc-plugin-diff` mod in `/plugin`. Space (`scroll:fullPageDown`) goes down a full viewport, and Shift+Space or B (`scroll:fullPageUp`) goes up by the same amount. PageDown (`scroll:pageDown`) and PageUp (`scroll:pageUp`) move half as far. G or Home reaches the top through `scroll:top`, and Shift+G or End reaches the bottom through `scroll:bottom`.

*Do those pager keys change how the fullscreen conversation scrolls?*
They don't. They are part of the `DiffDialog` context and apply only in the detail view, so the `Scroll` context keeps its defaults.

*My `keybindings.json` binds `diff:viewDetails`. Is it broken?*
It still works. Before v2.1.283, `Enter` used that separate action to open a file's diff, and the file list ignored `Select` bindings. An existing binding now functions in the file list as `select:accept`.